Festival-goers ask a Go app which band plays next, and Claude looks up the stage schedule while its reply scrolls by. The developer wrote filters to avoid printing non-text pieces, plus a buffer to keep the closing answer for a "saved tips" list.

Neither is needed with the Claude API Go SDK's streaming tool runner (beta), created by `client.Beta.Messages.NewToolRunnerStreaming`. Its `event.Delta.Text` is empty unless the event is a text delta, an incremental piece of text, so the inner loop can print it with no condition. When both loops have finished, `runner.LastMessage()` gives the last message.

```go
for events, err := range runner.AllStreaming(ctx) {
    if err != nil { log.Fatal(err) }
    for event, err := range events {
        if err != nil { log.Fatal(err) }
        fmt.Print(event.Delta.Text) // empty unless the event is a text delta
    }
}
message := runner.LastMessage()
```

That `message` is what the app can store in the list.